A skill that improved an agent's score on one model may stop helping after the model changes, and in that case it is removed. The trigger for checking is every model upgrade, at which point owners test their own skills again, both with and without each one, and delete those that show no remaining benefit. The anthropics/single-agent-loop-kit repository states this rule under "Retiring things" in its CONTRIBUTING-skills.md template.